**What is Claude Cowork for? I already ask Claude questions all the time.**

Claude Cowork is for handing off work. You brief Claude on a task, step away, and come back to results that are ready for your review. The work stays steerable from anywhere, so handing it over doesn't mean giving up control of its direction.

It suits jobs that take several steps and end in something you can check. Examples include a one-page account research brief, a formatted campaign brief built from rough notes, or the query, chart, and plain-English answer to an ad-hoc data question. Your part is the brief at the start, any steering along the way, and the review at the end.